`/corporate-legal:tabular-review` is the command that runs the `tabular-review` skill in the `corporate-legal` plugin of Anthropic's `anthropics/claude-for-legal` repository:

```
/corporate-legal:tabular-review
```

The skill's description lists the requests it is meant for. These include a user saying "tabular review", "review grid", "build a grid", "extract these fields from these contracts", "give me a spreadsheet of" or "batch review". It also applies when a user points at a folder of documents and asks to have them compared.